**`roles/claude.user` for self-hosted workers on Google Cloud**

`roles/claude.user` is the role that a self-hosted Claude Managed Agents (beta) worker needs on the project when it runs against Claude Models on Google Cloud (Anthropic managed). The worker authenticates with Google Cloud credentials. `roles/claude.admin` also works, though it adds organization-level access. Console-generated environment keys don't work on this platform.